Payment events, plan changes, invoice records and cancellation reasons together make up the "full commercial event chain", and keeping them connected and timestamped in a single linked data model is what allows billing questions to be cross-referenced. This explanation comes from the Claude marketplace listing for the Chargebee plugin, which credits Chargebee with holding the data in that form.